The TRES Finance Realized Gains & Losses report starts from everything in the Transaction Ledger, the baseline transaction export, and adds Cost Basis ($), Realized Gain ($), COGS ($), Running Balance (T), Running Balance ($), Inventory Method and ERP Account columns. COGS stands for cost of goods sold. The TRES Finance report catalog lists its uses as tax filing, capital gains reconciliation, cost basis audits that verify COGS per method, ERP pre-checks of the account columns and lot-level analysis.